**We run Claude Code through Amazon Bedrock, so I assume Claude Code Review will show up on our AWS invoice like everything else. Right?**

That assumption is wrong. Claude Code Review costs land on your organization's Anthropic bill. This holds even if your other Claude Code features go through Amazon Bedrock, and it's equally true for organizations that use Google Cloud's Agent Platform or Microsoft Foundry for those features.

Code Review is billed on token usage through usage credits, so when you budget for it or reconcile charges, look at the Anthropic bill. The choice of cloud provider for the rest of Claude Code doesn't change where review charges appear.